`id`, `prompt` and `results` are the three required fields of `Example`, the type for a test case in a hillclimb v2 `state.json` (claude-api skill eval reports). The first two are strings. `results` maps each variant id to a `RepResult[]`, the list of that variant's repetitions on the case. The map itself must be present, though an individual variant's array can be empty.

```ts
id:      string,
prompt:  string,
results: { [variant_id]: RepResult[] },
```